**Why did flipping the sort direction give me a 400?**

*I was paging through a Claude Managed Agents list newest-first, switched to `order=asc` halfway, and kept sending my cursor. I assumed a cursor was just a position.*

The cursor holds more than a position: it also encodes the sort direction. In Claude Managed Agents (beta), list endpoints that support sorting accept an `order` query parameter, either `asc` or `desc`. Each pagination cursor (the opaque value you pass as `page`) records the `order` of the request that produced it. Reusing that cursor with a different `order` returns a 400 error. To change direction, drop the old cursor, send a fresh request with the new `order`, and continue with the cursors that this request returns.